A team running a recipe-planning assistant has spent months tuning its prompts for Claude Fable 5. Now they are moving to Claude Fable 5.1, and someone has blocked out two weeks to rewrite every prompt from scratch.

That rewrite is probably unnecessary. Prompts written for Claude Fable 5 should perform well on Claude Fable 5.1 without changes. The newer model does behave differently in a handful of areas, among them effort levels, progress updates between tool calls, tool-call batching in agent loops and formatting in chat.

The practical route is to keep the existing prompts, watch what happens, and fix only the symptom that shows up. If latency and cost run higher than meal planning warrants, the team tests other effort levels. If chat replies carry less structure than a recipe needs, they address formatting. If the agent says little between tool calls, they look at progress updates.